**zoom/videosdk-react on GitHub**

`zoom/videosdk-react` is the official GitHub repository of `@zoom/videosdk-react`, the React SDK that supplies custom hooks and components for integrating the Zoom Video SDK into React apps. Its address is https://github.com/zoom/videosdk-react. The install command in the Zoom plugin's React hooks reference downloads the package from a release of this repository, v0.0.1:

```bash
npm install https://github.com/zoom/videosdk-react/releases/download/v0.0.1/zoom-videosdk-react-0.0.1.tgz
```